A nonprofit with only three or four employees is not too small for nonprofit pricing on Claude. Two seats are enough to meet the minimum, so such a group can take the Team plan under Claude for nonprofits. For one person working alone, the $20/month plan for individual users is Claude Pro.